One board game publisher runs two Claude products: a rules chat widget that calls the Messages API, and an overnight agent on Claude Managed Agents (beta header `managed-agents-2026-04-01`) that gathers reviews. Both should stick to the same 80 hobby sites, and the developer hopes to paste one list into both places.

The field names carry over, but their location changes. For the widget, `allowed_domains` or `blocked_domains` goes on the `web_search` or `web_fetch` tool inside each Messages API request. For the overnight agent, those same two fields go on the agent toolset, `agent_toolset_20260401`, in the `configs` entry of the web tool.

Size is the catch. In Managed Agents each list holds at most 64 domains, so an 80-entry list does not fit and must be cut down before the agent is created. An entry covers its subdomains, which can help merge related hosts.